**Q: Both Google Cloud offerings of Claude define "account" the same way for reusing thinking blocks, don't they?**

They differ. For preserved thinking, which determines which earlier thinking blocks a model can use, the account depends on where you call Claude:

- **Your organization:** Claude API, Claude Platform on AWS, Claude Models on Google Cloud (Anthropic managed), and Microsoft Foundry
- **Your AWS account:** Amazon Bedrock
- **Your Google Cloud project:** Claude Models on Google Cloud (Google managed)

This matters for blocks from Claude Fable 5.2, Mythos 5.2, Opus 5.6, Sonnet 5.6, Sonnet 5.5, and Haiku 5.5, which work only in the account that produced them or a linked one. In any other account, the API drops them, doesn't bill them, and doesn't fail the request.